**Q: Hi! I'm brand new to MCP tunnels and starting a project from scratch. I came across a token rotation URL under `/v1/organizations/tunnels`. Is that where I should begin, and what credentials do I need?**

Start somewhere else. The URL you found, `/v1/organizations/tunnels/{tunnel_id}/rotate_token`, is a deprecated Admin API endpoint that will be removed after a migration window. A new MCP tunnel integration belongs on `/v1/tunnels` on the Claude API, and it needs two things:

- The beta header `anthropic-beta: mcp-tunnels-2026-06-22`.
- A WIF token carrying the `workspace:manage_tunnels` scope.

Both differ from what the old endpoint uses, which is the `mcp-tunnels-2026-05-19` header and the `org:manage_tunnels` scope, so don't copy those values from older examples.